Before launching a lesson-planning agent for schools, a QA engineer wants tests showing that one school's credential can't spend another school's money, and that an old credential stops working.

The product uses Linked billing, part of Claude Platform OAuth (beta). Each school's Claude organization is tied to one of the vendor's user profiles and has its own OAuth access token. Two checks confirm that such a token is limited to its customer.

First, send a request with one school's token that names a different one of the vendor's user profiles. It should get `400 invalid_request_error`.

Second, refresh that school's tokens, wait a few minutes, and send a request with the earlier access token. It should get `401 authentication_error`. The wait is necessary because the earlier token stops working within a few minutes of the refresh, so an immediate test might still succeed.